**Q: How does ncr-writeup decide how many parts are suspect?**

It starts from three inputs: the work order quantity, the lot, and the production window. The ncr-writeup skill, part of Anthropic's Claude for Manufacturing plugin, tells Claude to reason explicitly from the suspected mechanism outward when scoping the affected quantity on a nonconformance report (NCR), and to state the assumption behind the scope. Where traceability is incomplete, the scope widens and the NCR says why it widened. The skill forbids the opposite move: "Never narrow it to make the number look better." It also points Claude to `reference/scope-and-containment.md` for this step.